**Which configuration governs a directly routed turn?**

A developer who tunes one entry in `fallbacks` may wonder whether it matters on turns where the requested model is bypassed. It does: the fallback model runs under the settings in its entry. The same turn, when streamed, shows the fallback model in `message_start`, since the Claude API has picked the model before opening the stream. Both details describe sticky routing, the server-side fallback (beta) behavior that keeps a conversation with the model that took over.